# Worked example: four runs of a preserved-thinking investigation

A team runs an agent on `claude-opus-5-5` through the Claude API. They want to know whether their harness edits history in ways that fail the prefix check, the test that the conversation before a replayed `thinking` block is unchanged. All runs send the beta `thinking-binding-controls-2026-08-01`, which adds `input_transformations` to the response.

**Run 1: no drops, no information.** The sample held only opening requests, which replay nothing. The same empty result could have come from short turns that returned no thinking block, or from a harness that strips thinking. The team now checks how many thinking blocks were replayed before looking at drops, in every run.

**Run 2: drops without a diagnosis.** They replay longer conversations captured under a partner's organization, using their own key. The blocks are dropped, yet the drops are undiagnosed and reveal nothing about the harness. A replay needs a key from the organization that made the capture, so they switch to their own captures.

**Run 3: beta header only.** With `prefix_mismatch_behavior` unset, the requests get no error and keep their blocks, and failures show up as `thinking_mismatch_allowed`. This locates the edits. It gives no figure for the cost of enforcement.

**Run 4: enforcement.** They set `thinking.block_binding.prefix_mismatch_behavior` to `"drop_block"` and measure that cost.

**Fixing.** Two causes emerge. The team writes a diff for the first, measures, writes a diff for the second, and measures again. A combined diff would have left them unable to attribute the improvement to either fix or to roll one back separately.